# Code review: a request to "finish" PROFILE.MD in the email-agent demo

A teammate working from a copy of `anthropics/claude-agent-sdk-demos`, the Claude Agent SDK demos repository, flagged one file in the `email-agent` demo as unfinished. The review thread follows.

**File under discussion:** `email-agent/agent/data/PROFILE.MD`

**Entire contents:**

```markdown
# Personal Profile - Ask the agent to fill this out
```

**Author:** This looks like a stub that someone forgot. It has a Markdown heading and no body. Should I write the missing text before we try the demo?

**Reviewer:** No text is missing. That single heading is all the repository provides for this file, and its wording explains the blank space. "Personal Profile" says what the file holds, and "Ask the agent to fill this out" says who is expected to write it.

**Author:** So the person using the demo isn't handed a form to complete?

**Reviewer:** Correct. The file has no template or list of fields beneath the title. The user's part is to ask the email agent to complete the profile.

**Author:** Then I'll leave it in `email-agent/agent/data/` exactly as it came and put the request to the agent instead.

**Outcome:** The thread closed with no edit to `PROFILE.MD`. The heading stayed as the only line, ready for the agent to fill in the profile when asked.